**Is there a per-model table showing where a pre-warm still pays off with extended thinking?**

*We run several older Claude models with `thinking.type: "enabled"`, and I'd prefer a lookup to an experiment.*

No such table is documented, so you have to measure. Extended thinking is accepted only on Claude 4.6 and earlier models and on Claude Mythos Preview, and the Claude API rejects it alongside `max_tokens: 0`. Your prompt cache pre-warm therefore goes out without that setting. Whether the resulting entry still serves your real requests depends on where the model renders the thinking configuration in the prompt, and that position isn't stated per model.

For each model, send the pre-warm, then one real extended-thinking request, and inspect `cache_read_input_tokens` on that first real request. It shows whether the warmed cache was read.